When a teammate reads Claude's diagnosis of an alert and sees that something in it is wrong, the place to fix it is the thread under that alert. The same goes for answering Claude or pointing it in another direction, and any member of the team can do it. Replying in the thread is how people steer Claude Tag during on-call triage.